# Status reference card: fix, wait or back off in the Claude Tag API

Failed calls to the Claude Tag API (beta, Claude Enterprise organizations only) return the standard Claude API error shape. Where a status has several possible causes, the body can include `error.details.error_code`; look that code up first, and rely on the status when there is none. If you call the API through the SDK or the `ant` CLI, upgrade to the latest version before anything else.

In the table, a Bundle is the Claude Tag resource that holds repositories, plugins, credentials and domain entries.

| Status | Meaning | Response |
| --- | --- | --- |
| `400`, no code | Invalid input, or an operation that doesn't apply to this channel, workspace, Bundle or organization | Correct what the message names |
| `401` | No `x-api-key` header, or an unrecognized key | Send an Enterprise Admin API key in `x-api-key` |
| `403` with a code | The kind of key, its scopes, or a change that the organization can't make | Follow the code |
| `403`, no code | A Claude sandbox with restricted network access, or a customer-managed encryption key (CMEK) | Send from outside the sandbox, or ask the Anthropic account team which Bundle restrictions apply |
| `429` | A Claude Tag API rate limit, or Slack limiting a setup request's channel lookup | Wait the seconds in `retry-after`, then resend |
| `500`, `503` | Internal error; usually temporary failure | Resend unchanged with exponential backoff, a limited number of times |

Three notes qualify the rows. Typical `400` causes in a Bundle request are a repository entry in none of the accepted forms, an unknown field in a plugins request, and an added plugin entry that isn't a plugin ID. Under CMEK, even a read of a Bundle's contents can return `403`. The resend rule for `500` and `503` doesn't cover creating a Bundle or requests for its repositories or plugins.